After two car-dealership groups merge, one trade-in chatbot on Claude Fable 5.1 runs in two Amazon Bedrock accounts. One first used Claude in spring 2026 and the other in October 2026. The bot rewrites earlier mileage figures, and a developer proposes routing everything through the older account.

That is not a safe shelter. The history-editing check can return a 400 when a thinking block (earlier model reasoning) comes back after the system prompt, tools or an earlier message changed. On Claude Fable 5.1 with `prefix_mismatch_behavior` unset, that 400 is possible. On Bedrock and Vertex it applies to accounts and projects that first used Claude there on or after August 31, 2026; earlier ones might or might not get it.

Both accounts need the same work: recover by stripping thinking blocks and retrying once, or with `"drop_block"` under beta `thinking-binding-controls-2026-08-01`, then stop editing history.